Not everything in the beta Rust SDK for the Claude API arrives with a plain `cargo add anthropic`. A project that manages resources through the Admin API must also run `cargo add anthropic --features admin`. One whose tests need a stand-in for the real API runs `cargo add --dev anthropic --features test-util`, where `--dev` records the entry as a dev dependency. Both additions are Cargo features of the same crate, named `admin` and `test-util`.